When two collectors should both receive the spans of one Claude API workspace, the organization can register each of them: a workspace's spans go to all enabled destinations covering it, not just one. Each registration is owned by the organization and records an OTLP/HTTP endpoint, the headers to send on every delivery, the content of the exported spans and the covered workspaces. That record is the telemetry destination, represented in the beta API by the `BetaTelemetryDestination` object.